The monthly bill for a greenhouse irrigation controller shows more output tokens than its developer expected. Claude's visible reply to a grower is often one sentence followed by a call to a soil-moisture tool, so she assumed output would be tiny.

Her requests to the Claude API combine thinking with tool use, and the first turn of such an exchange has more parts than the grower sees. The input is the tools configuration plus the user message. The output is three things: a thinking block (Claude's reasoning before it answers), a text response, and a tool use request. All three are billed as output tokens, including the reasoning and the tool call. Every one of these input and output components also takes space in the context window, the model's working memory for the request. The `usage` field in each response reports what the request consumed.